**Which federal income tax brackets does the tax-season-organizer skill list?**

The skill, in Anthropic's Small Business plugin, lists these brackets for a single filer in the 2025 tax year:

| Taxable income | Rate |
|---|---|
| USD 0 – USD 11,925 | 10% |
| USD 11,926 – USD 48,475 | 12% |
| USD 48,476 – USD 103,350 | 22% |
| USD 103,351 – USD 197,300 | 24% |
| USD 197,301 – USD 250,525 | 32% |
| USD 250,526 – USD 626,350 | 35% |
| Over USD 626,350 | 37% |

These are 2025 figures, and the skill says to check them against the tax year the owner is asking about before using them.